Sam, a sales consultant, leaves his laptop running all night so that Claude can finish long tasks, a habit from the retired beta that let him message his computer from his phone.

Cowork in the cloud removes that need for many tasks. Sam can start a task on the web, in Claude Desktop, or in Claude Mobile, and Claude keeps working even when his computer is off. Each task is its own session.

The exception is work that depends on the machine: tasks that use files, apps, or a browser on his computer need Claude Desktop open. Cowork also doesn't match Dispatch, the retired limited beta feature he used before, feature for feature. Organizations with the HIPAA configuration applied can't use Cowork in the cloud.